**One Claude iOS widget, two connectors. Possible?**

Not directly. Each custom Home Screen widget in Claude for iOS can use one connected app (a connector). To see content from several apps in one widget, use a scheduled task, which can combine content from more than one app and which Claude sets up for things like a morning digest. Whichever route you take, you're responsible for following the terms of the services the widget uses, and that includes any limits they set on automated access. Custom widgets are in beta on the Pro, Max, and Ultra plans.